**Q: Someone told me that through Qonto, Claude can both create requests and approve or turn them down. True?**

True, going by the tool list of Qonto MCP, the integration in the Claude marketplace's Qonto plugin that brings a Qonto business account into Claude. Its tools for requests include four names. Two create requests: `create_card_request` and `create_multi_transfer_request`. Two decide on them: `approve_request` and `decline_request`. The listing names handling team expense requests among the things Claude can do once Qonto MCP is connected. One condition applies throughout: according to the listing, every action runs with the same access you already have in the Qonto app.